Guidance on the syntax and patterns of hookify rules, the markdown-based guardrails that warn about or block unwanted Claude behaviors, comes from a skill shipped inside the Hookify plugin. The same skill is meant for requests to create, write or add such a rule, or to configure hookify. Its name is writing-hookify-rules.